Turning a response from the Claude API into real desktop activity is the application's job when `computer_toolset_20260801`, the computer use toolset, is enabled. The work runs on a container or virtual machine that the developer controls. Every `tool_use` block has to be processed, first to last, with its `input` supplying the arguments. To decide which action a block stands for, the code looks at the member tool's `name` (for example `type` or `screenshot`) together with the block's `toolset_name`.